A cloud administrator at an insurance company keeps getting the same chat message from developers: "Which Claude models can we call in our AWS region?" She has been answering from an outdated spreadsheet.

The AWS CLI can produce that list for Claude on Bedrock directly. The evaluation recorded in the Claude Cookbook's retrieval augmented generation guide (July 2, 2024) gave this command as the correct way to list the available Claude models in a region:

```bash
aws bedrock list-foundation-models --region=<region> --by-provider anthropic --query "modelSummaries[*].modelId"
```

She replaces `<region>` with the region she cares about. For `us-west-2`, the command becomes:

```bash
aws bedrock list-foundation-models --region=us-west-2 --by-provider anthropic --query "modelSummaries[*].modelId"
```

The result applies to the region named in the command, so she runs it again for each region her developers use. The AWS CLI must already be installed and configured.